# Release Checklist: Switching a Product to a Current Claude Model

Work through this list before pointing an application built for an earlier Claude generation at a current model through the Claude API. It has seven checks, grouped by where the change is made.

**In the prompt text**

- [ ] **Behavior is specific.** The prompt describes exactly what the output should look like instead of leaving Claude to infer it.
- [ ] **Quality modifiers are present where useful.** Wording that asks for more quality and detail can improve the result.
- [ ] **Features are requested by name.** If a generated page should have animations or interactive elements, the prompt says so explicitly.
- [ ] **Anti-laziness language is reduced.** This means instructions that pushed an older model to be more thorough or to use tools more aggressively. Claude 4.6 models are more proactive and might overtrigger on them.

**In the request**

- [ ] **Thinking configuration is updated.** For Claude 4.6 and later models, extended thinking is replaced with adaptive thinking, and effort sets how deeply Claude thinks.
- [ ] **No prefill remains.** A prefill is response text that the application places in the last assistant turn. Starting with Claude 4.6 models and Claude Mythos Preview, this is not supported, so any feature built on it needs an alternative before launch.

**In conversation handling**

- [ ] **History is append-only.** Every assistant turn is passed back as the API returned it, and its thinking blocks are left unchanged.

The first four checks can be done by reading prompts. The last three require reading the code that builds requests and stores conversations.